`disableBrowserExternalNavigation` set to `true` in managed settings has two effects on SSH and WSL sessions in the Claude Code desktop app. First, HTML previews in the Browser pane continue to open, but they don't run scripts. Second, the Files pane opens HTML files as code, a behavior that requires Claude Desktop v7.37095.0 or later. The key's main job is to turn off external browsing in the Browser pane for people and Claude.